**Is there any limit on how big a tool result can get when Claude Code writes it to disk? And would I know if something had been cut off?**

There is a limit of 1 GB. Claude Code 2.1.265 added that cap on tool results saved to disk, so a result that exceeds it ends up as a truncated file.

You do get told. The preview shown in the conversation says when a saved file was truncated. Before relying on a very large saved result, check that preview: if it reports truncation, the file on disk doesn't hold the whole output of the tool.